**Can I create a Claude Tag Slack workspace the way I create a channel?**

*I got Slack channel create and delete working for Claude Tag with the Anthropic Python SDK, so I assumed workspaces have the same five methods. Do they?*

They have three. The SDK lists no create or delete method for Slack workspaces, though it lists both for Slack channels. The beta resource offers these calls:

```python
workspaces = client.beta.organization.claude_tag.slack_workspaces
page = workspaces.list(**params)
workspace = workspaces.retrieve(id, **params)
workspace = workspaces.update(id, **params)
```

`list` sends GET /v1/organizations/claude_tag/slack_workspaces and returns `SyncPageCursor[BetaClaudeTagSlackWorkspace]`. `retrieve` sends GET /v1/organizations/claude_tag/slack_workspaces/{id}, and `update` sends POST to that same path. Those two each return a single `BetaClaudeTagSlackWorkspace`.